**Six operations for legal hold matters in Zoom Team Chat**

Six Zoom Team Chat API operations deal with legal hold matters, by the count in the Zoom plugin's Team Chat reference. With them an integration can list matters, add a matter, update one, delete matters, list a matter's files and download those files. All six paths start with the same prefix:

```
/chat/legalhold/matters
```

The reference, which mirrors Zoom's official API Hub OpenAPI document, groups these endpoints under the tag named Legal Hold.